**Editor's notes on a draft blog post about the Claude Messages API**

These comments were left on a post that introduces the Messages API, which gives developers direct prompting access to Claude models.

*Draft, paragraph 1:* "You can call it through the Claude API, Amazon Bedrock or Google Cloud."

*Note:* The list is incomplete, and it omits Microsoft Foundry altogether. Readers who work in Foundry can use the Messages API. Foundry shares a single support entry with the Claude API and the AWS and Google Cloud platforms, and that entry reads Available, all models. Please give the full set: the Claude API, Amazon Bedrock, Amazon Bedrock (bedrock-runtime), Claude Platform on AWS, Claude Models on Google Cloud (Anthropic managed), Claude Models on Google Cloud (Google managed) and Microsoft Foundry. All models are listed as available on each one.

*Draft, paragraph 2:* "First check whether your model is one of those that support the Messages API."

*Note:* Cut this sentence, because it suggests a subset that does not exist. Anthropic's support table for the Messages API has one row, with the status "Available" and the models "All models".

*Draft, paragraph 3:* "Since every model is available, zero data retention applies in the same way to every model."

*Note:* The first half is true, but the second half does not follow from it. Zero data retention (ZDR) is a data handling item with its own status, and that status is not stated uniformly across models. The Messages API is eligible for ZDR, and restrictions apply to the group of models that Anthropic calls Covered Models. Suggested wording: "Every Claude model is available through the Messages API, which is eligible for ZDR with restrictions for Covered Models."